An admin reviewing spend in Claude Enterprise may find rows with no recognizable project name. For a private classic project, the actual name can still be found in the Analytics dashboard, the Analytics API, or the Compliance API. A project on the new version of projects, which is in beta, keeps its name hidden in this report unless the whole organization can open it. In both the Spend by tag section of Organization settings > Spend > Usage and its exported CSV, those hidden names read "Private project."